To pass Zoom's URL validation challenge, a webhook server returns a JSON object of the form `{ plainToken, encryptedToken }`. The first field echoes `payload.plainToken` from the request. The second is the hex digest of an HMAC-SHA256 over that same token, with the webhook secret token (`ZOOM_SECRET_TOKEN`) as the key:

```javascript
const hash = crypto
  .createHmac('sha256', process.env.ZOOM_SECRET_TOKEN)
  .update(payload.plainToken)
  .digest('hex');
```

In the Zoom plugin for Claude's quickstart for Realtime Media Streams (RTMS), this logic runs when the incoming event is `endpoint.url_validation`.